# Design Note: Storage Layout for a Host That Embeds Claude Code

**Context.** Our service starts Claude Code on behalf of several tenants, and each session gets its own config directory. Claude Code writes a transcript, the saved record of a conversation, for each session. We want stable paths, bounded files, and a way to clean up on demand.

**Directory naming.** Left alone, Claude Code derives the project directory's name from the whole working directory path. We choose the name instead by setting the `CLAUDE_CODE_PROJECT_DIR_NAME` environment variable together with `CLAUDE_CONFIG_DIR`. The feature suits a host like ours, and it governs where both transcripts and auto memory are stored. It needs Claude Code v2.1.234 or later, which becomes our minimum version. Tenant A launches like this:

```bash
CLAUDE_CONFIG_DIR=/srv/tenant-a CLAUDE_CODE_PROJECT_DIR_NAME=work claude
```

Whichever directory the process starts in, transcripts land in `/srv/tenant-a/projects/work/` and auto memory lands in `/srv/tenant-a/projects/work/memory/`. The launcher must pass both variables in the shell environment on every start, because the name is ignored without `CLAUDE_CONFIG_DIR` and omitting the name brings back the derived directory.

**File growth.** Some jobs run through `claude -p` or the Agent SDK. For those two kinds of session, the `CLAUDE_CODE_TRANSCRIPT_LOCAL_GC` environment variable limits how large the transcript file grows, so we set it for those jobs.

**Cleanup.** Ordinary transcripts are left to age out under the retention sweep rules. When a tenant closes a project and we want the disk space back earlier, `claude purge` deletes the project's transcripts and related state ahead of the sweep.